A logistics company is planning a freight-quoting assistant and wants all model spending on its Google Cloud bill. Before committing, the lead developer needs to know whether everything on the roadmap will work there.

Claude Models on Google Cloud (Anthropic managed) is the Claude API, run by Anthropic and reached through a Google Cloud project. Its supported features fall into four areas: Messages API features (model capabilities, tools, context management, files and skills), Claude Managed Agents (agents, sessions, sandboxes and scheduled deployments), Claude Code, and administration and compliance.

The developer checks each roadmap item against those areas and against the offering's list of unsupported features. For anything that appears in neither place, the person to ask is the company's Anthropic account representative. Model support is a separate question, answered by the **Availability** section of each feature's own page.